**I want to personally sign off on every connector action marked "Needs approval" in Claude Cowork. Which mode does that?**

Use Manual mode, labeled "Manually approve." Claude pauses and asks for approval, and you review each request and choose Allow or Deny. How a connector tool behaves in Manual depends on its permission setting:

- "Always allow": approved
- "Needs approval": asks for permission
- "Always ask": asks for permission
- "Blocked": denied

Tools you've set to "Always allow" still go through without a prompt in Manual. Auto mode won't give you what you want, because it runs "Needs approval" tools without asking unless an automated check flags the action as risky.